# Timeline: when the 24-hour schema cache starts counting

Structured outputs make Claude's response follow a JSON schema that accompanies the request. Under zero data retention (ZDR), the feature is eligible in a qualified way. Prompts are not stored, and neither are Claude's outputs. One item is cached: the JSON schema, for up to 24 hours since its last use. Restrictions apply to Covered Models.

The words "since last use" decide how the period is measured. Suppose an order-processing service sends the same schema several times:

| Moment | Event | Schema may stay cached until |
|---|---|---|
| Monday 09:00 | First request with the schema | Tuesday 09:00 |
| Monday 17:30 | Another request with that schema | Tuesday 17:30 |
| Tuesday 14:00 | Final request with that schema | Wednesday 14:00 |

Counting from Monday morning would give the wrong answer, because the reference point is the most recent use. The 24 hours are also an upper bound, not a guaranteed duration. At no row in the table are the order texts or Claude's extracted values stored under these terms.

The same timeline describes strict tool use, which is turned on by setting `strict: true` on a tool. Strict tool use runs through the same grammar pipeline as structured outputs, so identical terms apply: only the schema is cached, the limit is 24 hours from last use, and Covered Models are subject to restrictions.

ZDR eligibility and release status are separate properties. Eligibility is qualified, while the status of structured outputs is stable on the Claude API, Amazon Bedrock, Amazon Bedrock (bedrock-runtime), Claude Platform on AWS, Microsoft Foundry, and Claude Models on Google Cloud in both its Anthropic managed and Google managed forms.